**Casebook: five Vega customers**

Anthropic's case study on Vega, an agentic cyber defense platform with Claude as a reasoning engine, describes several customers by type and not by name. Each entry below gives the situation and the result that the case study reports. SIEM stands for security information and event management, a kind of platform into which security data is ingested.

**A top-four global bank.** Three kinds of telemetry sat out of its reach: Amazon VPC Flow Logs, AWS CloudTrail and Microsoft 365. Ingesting them into a legacy SIEM would have added $6 million in cost. Using Vega's platform, the bank gained that telemetry.

**A customer with an EU data residency requirement.** This organization needed EU data residency for GDPR. In under three weeks, Vega stood up a dedicated control plane in Frankfurt that ran Amazon Bedrock's EU-hosted Claude models.

**A leading cybersecurity company.** Signature-based tools had missed a live malware infection there, and Vega uncovered it.

**An investment banking firm.** After running a proof of value, the firm decided to replace its legacy SIEM with Vega's platform.

**A Fortune 500 technology manufacturer.** The company had a large-scale Claude Code deployment and brought Vega in to monitor it for risks specific to AI agents. Prompt-based privilege escalation and unauthorized MCP installations are the two examples of such risks that the case study gives.